**Q: `mcp_servers` already tells Claude where my servers are. Isn't mentioning them again in `tools` redundant? I'd like to drop that part.**

Keep it, because the MCP connector (beta, Messages API, flag `mcp-client-2025-11-20`) requires both parameters together. `mcp_servers` defines the connections to remote MCP servers. `tools` must hold an `mcp_toolset` entry that references a server through `mcp_server_name`, and that value has to match a `name` in `mcp_servers`. A request that omits the toolset entry is rejected with a validation error.

Every listed server must be referenced by exactly one toolset, so two servers need two entries. In Python:

```python
mcp_servers=[
    {"type": "url", "url": "https://example/sse", "name": "billing"},
    {"type": "url", "url": "https://example/docs/sse", "name": "docs"},
],
tools=[
    {"type": "mcp_toolset", "mcp_server_name": "billing"},
    {"type": "mcp_toolset", "mcp_server_name": "docs"},
],
```